Anthropic's guide "Claude for the legal industry" opens with the claim that "The legal profession is at an inflection point." It ties this to legal work getting more demanding and names three pressures. Matters are more complex, clients expect faster turnaround, and hiring is harder than it used to be. These statements are Anthropic's own assessment of the state of the profession.